After a reorganization at a university, Amara's monthly connector report shows several lines with a blank team label, and her pivot table has merged them into one total. The table uses the readable team name as its key.

In rows from the beta Get Connector Usage endpoint (`GET /v1/organizations/analytics/connectors`) grouped with `group_by[]=rbac_group_id`, that label is `rbac_group_name`, the resolved display name of the RBAC (role-based access control) group. It is returned alongside `rbac_group_id` when name resolution is available, and it is null if the group has been deleted or its name could not be resolved.

The stable key is `rbac_group_id` (`rbac_group_...`). Amara should pivot on the id, show `rbac_group_name` only as a caption, and fall back to the id when the name is null. The endpoint needs a Claude Enterprise plan and an API key with the `read:analytics` scope.